**Design note: updating a findings importer for the new Claude Security experience**

**Context.** Our internal tool imports findings from Claude Security (beta, Claude Enterprise plans) through the Claude Security API and listens to its webhooks. Our projects were moved from the earlier version, and several of the tool's assumptions no longer hold.

**Identity.** In the API, moved projects and findings have new IDs and are dated at the move. An importer may therefore treat an old finding as a new one. We cannot match on the previous ID, so the first import after the move gets a manual duplicate check. Finding IDs in webhooks are now strings, and the ID column must hold a string.

**Fields we can rely on.** Findings arrived with their status, and dismissed or fixed ones kept their note. The owner, members and sharing were carried over where possible.

**Fields that were not copied.** Scan history, the scan schedule, links to fix pull requests, the date a finding was first found, and who dismissed it did not come across. Age reports should not read the move date as the discovery date.

**Project state.** A paused project has the status `paused`. The dashboard should display that value.

**Events.** Scan completed events are no longer sent, so the handler for them is deleted.

**Organization-wide webhook.** Organization-wide webhooks were not copied in the move. Ours has to be created again by an organization owner, who chooses "All shared projects" on the Webhooks page.